Lena pushed a list of four servers to two groups of devices, with the same typo in both copies: a port number wrapped in quotes. One group sees three servers in Claude Desktop. The other sees none of the four, and the app shows no message.

The difference is where she put `sshConfigs`, the key that pre-configures SSH connections. In the Claude Desktop configuration, the app ignores an entry with a missing or invalid field, such as `sshPort` in quotes, and keeps the other entries. In Claude Code's managed settings, one invalid entry makes Claude Code drop the whole `sshConfigs` key from that file or policy, and the app doesn't report it. Other keys there, including `disableDesktopLocalSessions`, still apply.

When every connection from Claude Code's managed settings disappears, Lena should check each entry for a bad field, starting with that quoted `sshPort`.